Enhanced capabilities and performance improvements over Claude Opus 4 came in an incremental update on August 5, 2025, and so did a restriction on request parameters. A developer could specify `top_p`, or could specify `temperature`, but was not allowed to specify both. The model that Anthropic launched that day with this rule was Claude Opus 4.1.